A traveler whose flight has been moved can hear about it from Claude, which can report what changed on a booked trip. Acting on that news by just asking Claude to rebook or cancel, even in the middle of the trip, takes an addition called Trip Concierge. Both capabilities are described in the Claude marketplace listing for AUTONOMAD, the travel plugin to which Trip Concierge belongs.